Banner Health, one of the largest nonprofit health systems in the United States, set a goal for its clinicians' workload against the backdrop of a national provider shortage. The goal is a 50% reduction of administrative tasks for clinicians by the end of 2029, to be reached while improving both patient and provider experience. Anthropic's case study of Banner reports this figure as a target, not as a result already achieved.